**Advice column: "Our whole stack is Java"**

*A reader asks:* We run Claude Managed Agents (beta) with a self-hosted sandbox and want the worker to execute a custom tool, one that our own code implements. Our team writes Java. Can we use the Java SDK's worker class, or simply start the `ant` CLI worker?

*Reply:* Neither route serves a custom tool. `EnvironmentWorker`, the class that accepts tool implementations, exists in three SDKs only: Python, TypeScript and Go. The `ant` CLI worker is ruled out for a different reason: it gives you no way to register an implementation.

That leaves two paths.

**Adopt the SDK worker in one of its three languages.** Hand it your tool, alongside the built-in toolset, through its tool factory. Python and TypeScript call the factory `tools`, and Go calls it `ToolsFunc`. The tool runs inside your sandbox, so it can call a Java service that the sandbox is configured to reach. If you follow the sandbox-per-session pattern, run the SDK worker inside the sandbox.

**Write your own worker.** You then take on a duty that the SDK worker handles in certain SDK versions: acting on the permission outcome of every custom tool call. Build that behavior into your worker.

Your platform may settle the question for you. On Claude Models on Google Cloud (Anthropic managed), you write your own worker. It uses Google Cloud credentials instead of the environment key, and it should report each custom tool's result by sending a `user.custom_tool_result` event.